A developer whose Messages API code allotted 10,000 tokens to thinking cannot look up an equivalent setting for Claude Sonnet 5.6, because budgets and effort levels have no fixed correspondence. The practical route is a small comparison: begin at `medium`, then try one or two more levels. The old budget is removed from the request. What takes its place is adaptive thinking, where Claude Sonnet 5.6 decides when and how much to think, together with the level set in `output_config.effort`.